**Q: I'm reviewing what Anthropic's canva-creator skill sends to HubSpot. What goes into the request for each social post?**

The skill, part of the small-business plugin, makes one POST to the HubSpot Social API for each calendar row whose path is `Canva (social)`. The request uses five fields:

- `channel`: the calendar channel mapped to a HubSpot account ID.
- `scheduledAt`: an ISO 8601 datetime, confirmed to be in the future before the call is made.
- `content.body`: the approved caption.
- `attachments`: the permanent Canva export PNG URL captured during design generation in Stage 3.
- `status`: `SCHEDULED`, never `PUBLISHED`.

Email rows get no such request, because canva-creator does not stage email content.